Nadia runs a nightly Python job that asks an agent to propose database migrations without executing them. Some mornings the proposal appears in her logs, and other mornings the log holds a single sentence and she cannot find the rest.

Her job uses plan mode in the Claude Agent SDK for Python, set with `permission_mode="plan"`, in which the agent drafts an execution plan without performing actions. An agent may deliver that plan in three ways, so the Claude Cookbook "chief of staff agent" notebook (published September 12, 2025) checks all three:

- the streamed message text
- content captured from Write tool calls
- Claude's internal plan directory, `~/.claude/plans`

Nadia had been reading only the first. The notebook also warns that plan mode is not yet fully adapted for headless SDK use: the agent will try calling `ExitPlanMode()`, which is relevant only in interactive mode.